**Briefing: legal authority behind the flags and labels in `/claim-chart`**

For attorneys reviewing patent charts from the `/claim-chart` skill in Anthropic's litigation-legal plugin (repository anthropics/claude-for-legal), this note lists the authorities that the skill attaches to its claim construction flags and invalidity labels. The characterizations are the skill's own, and the plugin treats every output as a draft that a lawyer reviews and verifies.

**Disputed terms (Step 2).** Claude is told to flag five categories of claim terms, and three come with named authority.

| Category | Examples | Authority or risk named |
|---|---|---|
| Terms with prosecution history | Amendments, arguments, disavowals | *Phillips v. AWH Corp.*, 415 F.3d 1303 (Fed. Cir. 2005); *Festo* estoppel |
| Relative terms | "substantially", "about" | Definiteness risk under *Nautilus, Inc. v. Biosig Instruments, Inc.*, 572 U.S. 898 (2014) |
| Computer-implemented terms | None listed | Alice / §101 exposure for invalidity |

The two remaining categories are listed in Step 2 without a case. One covers coined terms and terms defined in the specification. The other covers functional language: "configured to", "adapted to" and "operable to".

**Invalidity labels (Step 3).** Two mapping labels carry case citations. A row labeled `anticipation` asserts that a single reference contains every element, arranged as claimed, and the skill cites *Net MoneyIN, Inc. v. VeriSign, Inc.*, 545 F.3d 1359 (Fed. Cir. 2008) for that definition. A row labeled `obviousness-combination` means that a secondary reference supplies the element missing from the first. The skill adds that a motivation to combine is required under *KSR Int'l Co. v. Teleflex Inc.*, 550 U.S. 398 (2007), so finding the missing element in a second reference is not enough to support that label.